**Writing a shell loop to export Claude usage analytics. What's the stop condition, and which failure should I plan for?**

Keep going while the response's `has_more` is true. For each further page of the Usage and Cost Analytics API (beta), resend the request with the same parameters and add `page=` set to the `next_page` value you just received:

```
GET /v1/organizations/analytics/usage?starting_at=<start>&group_by[]=model&page=<next_page>
```

Plan for HTTP 410. It means the underlying data refreshed and your paging cursor expired. Don't resend that cursor. Restart from the first page, and discard the partial export so that rows aren't counted twice. SDK iterators can surface the same 410, so code that moves off curl still needs the restart path.